**Seeing how an MCP server behaves under heavy traffic**

A developer who wants to know how a Model Context Protocol (MCP) server holds up under concurrent or sustained traffic could write a script that recreates the connection's transport, headers and OAuth. The MCP Inspector removes that step. It can send repeated, concurrent calls over a connection of its own, either to one tool or to a weighted mix of tools, resources and prompts, and it reports a single latency and error-rate summary once the calls stop. The feature is called load testing.